Before an aging billing system is retired, an IT architect has to work out which business routines depend on it and which teams would feel the change. His spreadsheet lists systems, but it says nothing about the work that runs through them.

If his company has a Within workspace, the Within plugin in the Claude marketplace addresses this kind of question. Its connector, the Within MCP, links to the user's Within workspace and allows two things: querying the organization's processes, and exploring the process index knowledge graph. That graph links processes to systems and to teams, which are the relationships the architect needs to trace. He can look for the processes tied to the billing system and then see which teams those processes are linked to.